Icons are due for a brewery's internal people directory, one for each membership level in its Claude Enterprise organization. The front-end developer drew three (owner, admin, user) and wonders whether the custom "Lab reviewer" role needs a fourth.

The count is nine, and "Lab reviewer" is not among them. In the Compliance API, `organization_role` on records from List organization users holds a built-in membership level within the listed organization: `primary_owner`, `owner`, `admin`, `membership_admin`, `billing`, `developer`, `claude_code_user`, `managed`, or `user`.

Custom role-based access control (RBAC) assignments sit on an independent axis, returned by List roles. A record showing `"organization_role": "user"` reveals nothing about whether that person holds a custom role. The directory should draw nine icons for the built-in level and present custom roles separately. Listing users requires the `read:compliance_user_data` scope.